**Q: According to Anthropic, what do the companies with the best AI returns have in common?**

They are deliberate. Anthropic made this claim in its April 30, 2026 article "Building AI agents for the enterprise," and it named three things those companies are deliberate about: teaching AI to employees, choosing where to apply it, and deciding what to build next. In the article's words: "The companies getting the biggest returns from AI are being deliberate about how they teach it to employees, where they apply it, and what they build next." The article introduces a guide with customer stories from L'Oreal, Lyft, and Rakuten.